"Best practices for prompt engineering for 2026", an Anthropic article of November 10, 2025, says the art of prompt engineering is selecting the right combination of techniques for a specific need, not using every technique available. Its sample prompt extracts financial metrics from a quarterly report as JSON and combines five techniques. These are explicit instructions, context (the data is for automated processing), permission to express uncertainty (use null rather than guessing), format control (begin with an opening brace) and this example structure:

```
{
  "revenue": "value with units",
  "profit_margin": "percentage",
  "growth_rate": "percentage"
}
```